**Q: Nimbus Land plugin for Claude: which tools cover deploying and setup?**

Seven of the tools on the Nimbus Land listing in the Claude marketplace fall under deployment and setup:

- `deploy_app`
- `deploy_source`
- `detect_source`
- `create_source_upload`
- `connect_repo`
- `add_sqlite_database`
- `add_volume`

Although `connect_repo` is among them, the listing says no Git repository is needed to deploy, and no command line either. It describes the process as telling Claude "Deploy this to Nimbus Land," after which Claude puts the work online and returns the link. Per the listing, tools that change things ask first.